**My exported transcripts end mid-conversation**

*Some local session exports from the Claude Compliance API lack the last messages, with no errors. My loop quits once `len(data) < limit`.*

That exit condition is the bug. The local session messages endpoint (Claude Enterprise only) may close a page early when the response hits its size limit, so a short page can still have more behind it. `limit` defaults to 100 and caps at 1,000, but the count returned tells you nothing about completeness. Stop only when `next_page` is `null`. In Python with `requests`:

```python
import os
import requests

session_id = "clls_01HxKpLmNoPqRsTuVwXyZaBc"
url = f"https://api.anthropic.com/v1/compliance/apps/sessions/local/{session_id}/messages"
headers = {
    "x-api-key": os.environ["ANTHROPIC_COMPLIANCE_ACCESS_KEY"],
    "anthropic-version": "2026-10-21",
}
messages, params = [], {"limit": 1000}
while True:
    resp = requests.get(url, headers=headers, params=params)
    resp.raise_for_status()
    body = resp.json()
    messages += body["data"]
    if body["next_page"] is None:
        break
    params["page"] = body["next_page"]
```